Substantive client letters, draft filings and court-facing status always go to the supervising attorney in a law school clinic's practice-area guide, and each of these three gates is marked `supervisor (fixed)`. A gate is the rule for whether a piece of student work needs supervisor review. Four other kinds of work product are open to the supervisor's decision: the intake summary, the internal memo, the routine client letter and the research roadmap. Both groups appear in the Review gates table produced by `/legal-clinic:build-guide`, which belongs to the legal-clinic plugin in Anthropic's claude-for-legal repository.